The forecasting skill in Anthropic's Claude Tag analytics deployment in Slack is a markdown instruction file covering when and how to fit a simple trend, seasonality assumptions, and when to refuse because a series is too short or too noisy. A second file, the cohort and retention analysis skill, holds standard cohort definitions, the retention curve template reported to leadership, and gotchas such as left-censoring and survivorship that trip up naive implementations. Anthropic's data team described both in August 2026.